The ClinicalTrials.gov connector for Claude provides six primary tools, each reaching a different dimension of clinical trial data:

- `search_trials`: general trial discovery
- `get_trial_details`: the full protocol of one trial
- `search_by_sponsor`: trials funded by a company or institution
- `search_investigators`: principal investigators and research sites
- `analyze_endpoints`: comparison of outcome measures
- `search_by_eligibility`: trials matching demographic and clinical criteria

Together they give Claude access to the NIH/NLM registry of over 500,000 studies.